**Q: Same prompts, higher token counts after switching from Claude Haiku 4.5 to Claude Haiku 5.5. Bug?**

That's expected behavior. The tokenizer is the component that splits text into tokens, and Claude Haiku 5.5 uses a newer one. It counts identical text as about 30% more tokens than Claude Haiku 4.5 does, so a prompt that measured 10,000 tokens before would come to roughly 13,000.

Any estimates you made with Haiku 4.5 counts need redoing. This matters for Haiku 5.5 pricing, which is $0.10 / $0.50 per million tokens for prompts of 100K tokens or fewer and $0.50 / $2.50 above that. A prompt of 80K tokens on Haiku 4.5 would be around 104K on Haiku 5.5 and cross that threshold.